**Is it true that acquisition, win-back and last-call drafts in the commerce-agents marketing skill differ in just two fields?**

Yes. The marketing-campaigns skill of the merchant agent in anthropics/commerce-agents calls these types "shapes" and says they differ only in the audience and the objective, the two fields passed to `stage_campaign`.

- An acquisition push names people who have not bought before, and its objective is first orders in the window.
- A win-back names people inactive for a set period, and it is measured on their activity a month later.
- A pre-arrival or last-call send names people with a date coming up, along with the add-on or sell-through it should move.